# Questions and answers: group members, role permissions and plugins in the Anthropic Rust SDK

The answers cover beta organization resources in the Anthropic Rust SDK (anthropic-sdk-rust). RBAC stands for role-based access control.

**How do I see who is in an RBAC group?**
Call `client.beta().organization().rbac_groups().members().list(MemberListParams)`. The request is `GET /v1/organizations/rbac_groups/{rbac_group_id}/members`, and awaiting it gives `Page<BetaRbacGroupMember>`.

**Which methods put a user into a group or take one out?**
They are named `add` and `remove`, both on `rbac_groups().members()`. `add(MemberAddParams)` sends `POST /v1/organizations/rbac_groups/{rbac_group_id}/members` and hands back a `BetaRbacGroupMember`. `remove(MemberRemoveParams)` sends `DELETE /v1/organizations/rbac_groups/{rbac_group_id}/members/{user_id}` and hands back a `BetaDeletedRbacGroupMember`.

**Where are the permissions of a role?**
They have a nested resource: `client.beta().organization().rbac_roles().permissions().list(PermissionListParams)` returns `Page<BetaRbacRolePermission>` from `GET /v1/organizations/rbac_roles/{rbac_role_id}/permissions`.

**How do I list my organization's plugins or fetch one?**
Start from `client.beta().organization().plugins()`. `list(PluginListParams)` maps to `GET /v1/organizations/plugins` and returns `Page<BetaPlugin>`. One `BetaPlugin` comes from `retrieve(PluginRetrieveParams)`, which maps to `GET /v1/organizations/plugins/{plugin_id}`.

**Can the same resource write plugins too?**
Yes. `create(PluginCreateParams)` uses `POST /v1/organizations/plugins`, and `update(PluginUpdateParams)` uses `POST /v1/organizations/plugins/{plugin_id}`. Either one returns `BetaPlugin`.

**Is a plugin taken away with `remove`, like a group member?**
No, the `plugins()` method is `delete(PluginDeleteParams)`. It sends `DELETE /v1/organizations/plugins/{plugin_id}`, and the awaited type is `BetaDeletedPlugin`.